**Member keys in the browser toolset's `configs`**

The `configs` object of `browser_toolset_20260801`, the browser toolset in the beta Claude Messages API, is keyed by member name. Accepted keys include `type`, `close_tab`, `double_click`, `file_upload`, `find`, `form_input`, `get_page_text`, `hold_key`, `hover`, `javascript_exec` and `key`, among others. Each key is optional, may be null, and holds the config overrides for that one member. The `type` key inside `configs` refers to the member named `type` and is separate from the entry's own `type` field.

```json
{
  "type": "browser_toolset_20260801",
  "configs": {"type": null, "hover": null}
}
```